Adding the bash tool to a Claude request contributes 325 input tokens on Claude 4.7 and later models and Claude Mythos Preview, or 244 on Claude 4.6 and earlier models. Such costs remain separate when bash or the text editor tool accompanies computer use. They also remain separate when bash, the text editor, computer use or your own tools accompany browser use. The computer use and browser use overhead figures do not absorb the token costs of companion tools.